The `skills` array in a skill-bundle plugin's Claude Code marketplace entry lists paths, each relative to `source.path` and each pointing at a directory that contains a `SKILL.md`. A path is not limited to one level. The anthropics/claude-plugins-official README gives this example, which exposes a curated subset of skills drawn from multiple library subdirectories:

```json
["./libA/skill-1", "./libB/skill-2"]
```